Similar trials inform a new protocol through a fixed set of details: comparator, inclusion and exclusion criteria, duration, primary and secondary endpoints, sample size, phase, status and results, and whether the design is an RCT (randomized controlled trial), single-arm or crossover. Claude collects these from ClinicalTrials.gov and keeps the user told of each search and each review of trial details as the work proceeds. The extraction list and the reporting rule are both set by the clinical-trial-protocol skill, a Claude Code skill in Anthropic's anthropics/healthcare GitHub repository.